**New to connectors here. After I link Microsoft 365, when does Claude go into my mail and files, and can I undo it later?**

Claude accesses Microsoft 365 through the connector in two situations: when you ask for something that needs it, and when a scheduled task you set up needs it. That second case means access can happen through a task you created earlier as well as through a question you type in a chat.

You can disconnect at any time, and doing so removes Claude's access. For a personal Microsoft account, find Microsoft 365 in your connected services and click "Disconnect." The permission you granted stays active in your Microsoft account until you remove it there.